`cma-server` and the workers split the labor in self-hosted Claude Managed Agents. On the server's side are the API, the agent loop, the storage of agents, sessions, and session history, and the calls to your inference provider whenever the agent needs the model. An agent's shell and file tools are never executed by `cma-server`. Workers handle those: they are programs that poll the server for work and run the tools in your sandboxes.